The backend of a warehouse label-checking system makes raw HTTP calls without the Anthropic SDK. Its developer holds an identity token from his identity provider and needs to know the minimum he must send to get a Claude API token in return.

He is performing the Workload Identity Federation (WIF) token exchange, a JSON request to `POST /v1/oauth/token` with four required fields:

```json
{
  "grant_type": "urn:ietf:params:oauth:grant-type:jwt-bearer",
  "assertion": "eyJhbGciOiJSUzI1NiIs...",
  "federation_rule_id": "fdrl_...",
  "organization_id": "<organization UUID>"
}
```

The `grant_type` value never changes. The `assertion` is the OIDC JWT that the identity provider issued. The `federation_rule_id` is the tagged ID, beginning `fdrl_`, of the federation rule to evaluate, and `organization_id` is the UUID of his Anthropic organization. A fifth field, `workspace_id`, becomes required if the rule is enabled for all workspaces or for more than one.